**Unlisted tools in business-pulse**

The business-pulse skill in Anthropic's small-business plugin calls the connectors it names "the tested paths, not a wall." When an owner wants the business snapshot to use a tool that isn't connected or listed, the skill tells Claude to offer `build-connector`. Once that connection exists, the tool joins business-pulse like any other optional connector and falls under the same approval gates.